Suppose automation holding an OAuth token sends `POST` to `/v1/organizations/federation_issuers/{issuer_id}` to change a registered identity provider, and that issuer also backs an `org:admin` federation rule. Claude Platform's Admin API does not permit this update. In Workload Identity Federation, an issuer is off limits to updates by OAuth callers once a rule it backs has a scope outside `workspace:developer` and `workspace:inference`. The deciding value is the rule's `oauth_scope`.